**Can I pass an email address to the Claude Enterprise sign-out call? And how does my script know that it succeeded?**

The Admin API's beta `POST /v1/organizations/users/{user_id}/sign_out` takes the member's `id` in the path, not an email address. Get the `id` from `GET /v1/organizations/users`, which can filter by `email`. The lookup needs the `read:members` scope and the sign-out needs `write:members`.

Success is a 200 status with the member object. The role and the other fields are unchanged, so check the status code and don't look for a difference in the data:

```json
{
  "type": "user",
  "id": "user_01AbCdEfGhIjKlMnOpQrSt",
  "email": "jane@example.com",
  "name": "Jane Smith",
  "role": "user",
  "added_at": "2026-06-12T09:14:03Z"
}
```